The trend, volatility and historical range of a bond futures basis are assessed in the fifth step of the `/analyze-bond-basis` command, part of the LSEG Financial Analytics Plugin. That assessment needs pricing history for two instruments, the future and its cheapest-to-deliver (CTD) bond. The command directs Claude to request each history with the settings below from the tool `tscc_historical_pricing_summaries`.

```
tenor: "3M", interval: "P1D"
```